**Side by side: applying edited settings on Docker Compose and on Kubernetes**

A self-hosted Claude Managed Agents server reads one YAML settings file. After an edit, both deployment types require a restart and then a check that the servers came up.

| | Docker Compose | Kubernetes |
| --- | --- | --- |
| Settings location | `compose.config.yaml`, beside `docker-compose.yml` | `server.config` in the server Helm chart, edited in the values file |
| Working directory | The one holding the file | Top of the installed release's archive |
| How failure hides | The restart succeeds although the server can't start | Old servers keep old settings, but only until they restart |

On Compose, restart and then confirm that the status reads `healthy`:

```bash
docker compose restart cma-server
docker compose ps cma-server
```

Kubernetes needs three steps:

```bash
# Append every values file and --set value that the servers use now
helm upgrade cma-server kubernetes/server/chart --namespace cma-server --wait
kubectl -n cma-server rollout restart deployment -l anthropic.com/role=server
kubectl -n cma-server rollout status deployment -l anthropic.com/role=server --timeout=5m
```

The Helm step carries two hazards. First, any values file or `--set` value missing from the command can be dropped. Second, the chart deploys the image of the release it shipped with, unless your values set `image.tag` or `image.reference`. Running from a newer archive can therefore upgrade both servers and database while skipping the backup that an upgrade requires, which is why the installed release's archive is the one to use.

If `rollout status` reports a failure, repair it at once rather than relying on the old servers.